More effort and a frontier advisor delivered about the same value in Anthropic's coding measurement. Plotted by score and cost, a result of 90.1% at $2.92 per attempt fell about on the curve that Claude Opus 5.5 traces alone as its effort changes. The result came from Opus 5.5 at `high` consulting Claude Fable 5.1 roughly 1.4 times per attempt on an internal agentic-coding benchmark. Against Opus 5.5 at `high` without advice, it gained 1.7 points, borderline against run-to-run noise, at about 2.1 times the cost. This setup is the advisor strategy, enabled by the beta advisor tool.